**Q: Hand-writing a rule for the Claude Cookbook moderation engine. Which keys? And if I skip `action`, does it reject?**

Skipping `action` doesn't reject. The Python engine in "Content policy enforcement with Claude" defaults to `flag`, which sends content to human review. The other value, `block`, rejects it. A compiled rule carries `id`, `policy_ref`, `policy_text`, `action` and a `when` condition (the violation), plus an optional `scope` condition (where the rule applies). This is the guide's synthetic example, which is not real compliance guidance:

```json
{
  "id": "5.1_nj_gambling_helpline",
  "policy_ref": "5.1",
  "policy_text": "Gambling creatives running in New Jersey must display the 1-800-GAMBLER helpline.",
  "action": "block",
  "scope": {"all": [
    {"field": "state", "op": "eq", "value": "NJ"},
    {"field": "ad_category", "op": "eq", "value": "gambling"}
  ]},
  "when": {"not": {"field": "disclaimer_text", "op": "regex", "value": "1-800-GAMBLER"}}
}
```